**Troubleshooting: a 400 error after switching to Claude Sonnet 5.6**

*Symptom.* An application that worked on an earlier Claude model now targets `claude-sonnet-5-6`, and some or all of its Claude API requests fail with a 400 error.

*First suspect: request settings.* Claude Sonnet 5.6 has request requirements, and certain settings can make a request fail. Search your request-building code for these three:

1. **Forced tool use.** Look for requests that require the model to call a tool. On Claude Sonnet 5.6 this setting can return a 400 error.
2. **Prefill.** Look for requests that supply the opening of Claude's reply for the model to continue. Prefill can also trigger a 400 on Claude Sonnet 5.6.
3. **Sampling parameters.** Look for parameters that adjust how the model samples its output. They belong to the same group of settings that can fail on Claude Sonnet 5.6.

These three are examples of the problem settings and may not be the complete set. The "Request requirements" part of the Claude Sonnet 5.6 migration guide covers the subject, so compare your request against it.

*Second suspect: edited history.* Thinking blocks are the parts of a response that carry the model's thinking, and adaptive thinking is always on for Claude Sonnet 5.6. When you send those blocks back in a later request, editing earlier turns of the conversation can return a 400 error. Check whether your code rewrites previous messages between calls. Anthropic explains this failure under the topic of preserved thinking.

Both causes surface with the same status code, so check both before you conclude that the problem is found.